Systems thinking, judgment and taste have become the most important skills for engineers at Thomson Reuters, in the view of their CTO, for whom writing lines of code "is no longer the job." Outside engineering, he observes AI making people "more T-shaped," so they can work across product, design and finance. These remarks, published in an Anthropic article dated July 8, 2026, come from Joel Hron.